# Worked example: which agent proxy rule decides a request?

In a Claude Code agent proxy profile, a rule determines what happens to a session's outbound requests that match it. The Compliance API (`GET /v1/compliance/activities`) logs each new rule as `ccr_agent_proxy_rule_created`. Here are two such activities for one profile, trimmed to the fields that matter:

```json
[
  {
    "type": "ccr_agent_proxy_rule_created",
    "rule_id": "apr_01HXA...", "profile_id": "capp_01HX...",
    "priority": 20, "action": "allow", "mode": "enforce",
    "protocol": "http", "hosts": ["api.example.com"],
    "hosts_truncated": false, "ports_truncated": false
  },
  {
    "type": "ccr_agent_proxy_rule_created",
    "rule_id": "apr_01HXB...", "profile_id": "capp_01HX...",
    "priority": 10, "action": "require_approval", "mode": "enforce",
    "protocol": "http", "hosts": ["api.example.com"],
    "hosts_truncated": false, "ports_truncated": false
  }
]
```

Suppose an HTTP request to `api.example.com` matches both rules.

**Step 1: connection kind.** `protocol` is `"http"` for both. Its other values are `"mysql"`, `"postgres"`, `"ssh"`, `"tcp"` and `"unspecified"`.

**Step 2: hosts.** Patterns are recorded in canonical form, meaning lowercase with internationalized names in their ASCII encoding, as in `"api.example.com"` or `"*.example.com"`. The optional array holds at most 100 entries. Here `hosts_truncated` is `false`, so nothing is missing. `ports_truncated` gives the same signal for the ports list.

**Step 3: mode.** Both rules are enforced. A `"shadow"` rule is only observed, a `"disabled"` rule is switched off, and `"unspecified"` is the remaining value.

**Step 4: order.** Lower `priority` numbers are evaluated first, and the first matching rule decides. Priority 10 comes before 20.

**Result.** Rule `apr_01HXB...` decides, so the request requires approval even though an `"allow"` rule also matches. The full set of `action` values is `"allow"`, `"deny"`, `"require_approval"` and `"unspecified"`.